**`/logout` on Amazon Bedrock**

`/logout` is unavailable in Claude Code when you use Amazon Bedrock. The reason is that authentication is handled through AWS credentials, such as an access key or an AWS SSO profile. The restriction applies to sessions with Amazon Bedrock enabled, which in a manual setup means that the environment variable `CLAUDE_CODE_USE_BEDROCK=1` is set.